**When an MCP connector cannot take the file Claude offers**

Sometimes a Claude connector's tool has to turn down an upload, for example because the user can't write to the destination or the file is too large. Two files with an identical `id`, or a file with `data` the server won't accept, are also grounds for rejecting the call. Under the experimental MCP extension `io.modelcontextprotocol/files`, the server answers Claude's first `tools/call` without an upload target. It returns a refusal instead: `resultType` is `"complete"`, `isError` is `true`, and `content` has one sentence telling the user something they can do about it.